`claude.content` is a reserved metadata key on transcript entries in Claude for Foundation Models, the beta Swift package for Apple's Foundation Models framework on the OS 27 betas. Under it, the package keeps everything the API needs back on later turns: thinking signatures, search results, citations, and a search that was still running when the model called one of your tools. The package replays this data for you, including across a persisted `Transcript`. Treat the key's value as opaque.